When streaming is enabled, the Claude API delivers content in blocks, and a block is not always text: it can also contain tool use or other content. An application parsing the stream can tell where each block begins and where it finishes. The beginning of a new block is marked by the ContentBlockStart event, and its completion is signaled by the ContentBlockStop event.